An administrator who wants to stop users from adding their own plugins in Claude Desktop on 3P can hide all of the app's add-a-plugin options and have it reject uploads. This does not clear out what is already there: an installed plugin, or one copied onto the disk from outside the app, is left alone and not blocked. The setting is the boolean key `userPluginUploadsEnabled` ("Allow user-added plugins", since 1.37937.0), turned off, and it works only in third-party mode.